**Editing `loop.md` and its size limit**

`loop.md`, the file that supplies the default prompt for a bare `/loop` in Claude Code, can be edited while a loop is running. Changes take effect on the next iteration, which lets you refine the instructions as the loop goes. The file has a size limit: content beyond 25,000 bytes is truncated, so keep it concise.